The `skills` array in Claude Managed Agents belongs to the agent definition. You pass it to `client.beta.agents.create()` along with the agent's name, model and system prompt, and it lists the skills attached to that agent. A skill is a reusable, filesystem-based resource holding workflows, context and best practices for a domain. Attachment happens when the agent is defined rather than on the session, and the agent then uses an attached skill automatically whenever it is relevant to the task at hand.